A user of Tribe AI's Brand Voice plugin for Claude Cowork who wants new guidelines built from scratch needs the guideline-generation skill, and one who wants to locate brand materials needs discover-brand. Producing content under guidelines that already exist is a different task. Requests like "write a Slack message", "create a pitch deck", "draft a proposal", "write an email" or "write a LinkedIn post", and remarks such as "make this sound like us", "write in our voice", "on-brand" or "this doesn't sound on-brand", are meant for the brand-voice-enforcement skill.